Marta is building a desktop agent that connects to several Model Context Protocol (MCP) servers, and she stores the workflow instructions those servers offer in a dictionary keyed by each one's short title. Entries keep overwriting each other.

Those instructions are skills, directories containing at least a `SKILL.md`, served through the MCP Skills Extension (SEP-2640, a Final-status proposal created 2026-04-23). Under that extension, a skill's `name` is only a label, not an identifier. Within one server, the identifier is the skill's `uri`, such as `skill://git-workflow/SKILL.md`. Across servers, it is the pair of server identity and `uri`.

Marta's agent is the host, the application consuming skills, and it talks to many servers, so it needs the pair. She rekeys her dictionary on server identity plus `uri` and keeps `name` as the label shown to people.